User-level Zoom OAuth apps have their own entry among the common `.env` keys that the Zoom plugin documents. In the plugin's environment variables hub, a cross-product reference in the partner-built folder of anthropics/knowledge-work-plugins, the value for such apps is traced to the OAuth redirect/allow list in Zoom Marketplace. A developer building a user-level OAuth app stores it under the name `ZOOM_REDIRECT_URI`.